**`tool_use` after tool search**

A `tool_use` block is Claude's call to a tool that the developer runs, and it keeps that meaning when the tool was found through the Claude API's tool search feature (Claude 4.5 and later models). After discovery, Claude calls the tool with a regular block and the response ends with `stop_reason: "tool_use"`. The developer runs the tool and returns a `tool_result` exactly as in standard tool use. The call in JSON:

```json
{
  "type": "tool_use",
  "id": "toolu_01XYZ789",
  "name": "get_weather",
  "input": { "location": "San Francisco", "unit": "fahrenheit" }
}
```